At month's end, Greg, who manages a neighborhood restaurant, has bills from the produce supplier, the linen service and the repair technician. He likes the idea of an AI assistant lining them all up, but he asks one thing first: could money leave the account before he has looked at it?

With the Melio plugin for Claude, it does not. The plugin connects a Melio bill-payment account to Claude and lets a user line up a single payment or pay several bills at once across different vendors. The work is split in two steps. Claude prepares each payment, and the user then reviews and confirms it in Melio before any money moves. Greg could ask Claude to line up all three bills together, then go to Melio to check and confirm them.